A `PermissionRequest` hook, whatever its matcher, keeps Claude Code's critical-path removals on their usual prompt or denial in `bypassPermissions` mode. So does a mod handling the same event, and so does a `--permission-prompt-tool` or Agent SDK `canUseTool` callback when `--permission-prompts none` isn't used. With any of these handling permission prompts, `CLAUDE_CODE_EVEN_MORE_DANGEROUSLY_SKIP_PERMISSIONS` does nothing until you take the handler out and restart `claude`. The variable requires v2.1.311 or later and drops a safety prompt for destructive deletes, so keep it to isolated environments you can afford to lose.